`iq_playlist:read` and `iq_playlist:read:admin` are classic OAuth scopes in Zoom's Zoom IQ group, and both carry the description "View all playlists information". Their API lists are short and identical. The `classic-scopes.md` reference in the Zoom plugin (anthropics/knowledge-work-plugins) shows two entries under each scope: Get a user's playlist, and the same API marked [Deprecated].